An IT administrator at a European retailer routes Claude Sonnet 4.6 traffic through an Amazon Bedrock upstream named `bedrock-eu`. That region has its own token prices, and the company also gets 15% off everything. He wants the Claude apps gateway to count spend that way.

Both needs fit in the `pricing` block of `gateway.yaml`, available with Claude Code v2.1.227 or later on the gateway server:

```yaml
pricing:
  multiplier: 0.85
  overrides:
    - upstream: bedrock-eu
      model: claude-sonnet-4-6
      input: 3.30
      output: 16.50
      cache_read: 0.33
      cache_write: 4.125
```

The override row sets Sonnet 4.6 rates, in USD per million tokens, for the `bedrock-eu` upstream. The `multiplier` then meters every amount at 85%, including the overridden ones. Here the legacy `cache_write` key supplies both cache write rates.